**Q: I was told Claude Mythos Preview is adaptive-only and that `budget_tokens` has no place there. True?**

Not according to the model's own error message. When a Claude API request sends thinking type `"disabled"` to Claude Mythos Preview, the 400 response describes two modes. A request that doesn't specify `thinking` gets adaptive thinking by default. For extended thinking, the message says to use `"thinking.type.enabled"` with `"budget_tokens"`.

What Claude Mythos Preview lacks is an off state: it always thinks. If you were reaching for `"disabled"`, the recommended fix is to leave out `thinking` and lower the effort level, which is set in `output_config.effort`.